**Claude Managed Agents session budget with a workspace spend limit**

A Claude Managed Agents session budget and a workspace spend limit are the two controls to set when an agent loop has a few very costly runs. Session budgets belong to the tradeoff levers on Claude Platform, which exchange cost for intelligence. The workspace spend limit is the backstop behind every cost lever. A budget's amount is given in cents, so "500" means $5.